Code examples, commands and screenshots are what a technical writer uses to follow "Show, don't tell", while referencing other docs instead of copying them satisfies "Link, don't duplicate". Both rules are among the five writing principles of the `documentation` skill, part of the Engineering plugin in the anthropics/knowledge-work-plugins repository.